# How to keep idle chats and update Claude Desktop before moving to Claude Enterprise

Order matters when you prepare Claude Desktop on a cloud provider, such as Amazon Bedrock, for a move to Claude Enterprise. Raise retention first, update the app second, and make the configuration change only after both. "Claude (third-party)" below means the app as it runs on your cloud provider.

**1. Raise retention before updating.** If you set `chatSessionRetentionDays`, `taskSessionRetentionDays`, or `codeSessionRetentionDays`, Claude Desktop deletes chats and sessions left unused for that number of days, and anything deleted can't migrate. To keep idle work, set all three to `3650`. When a bootstrap server or a Claude apps gateway supplies your settings, change the values there.

**2. Use the key name you already have.** `taskSessionRetentionDays` was previously called `coworkSessionRetentionDays`. A configuration with the older name takes the value under that name, and one with both names needs both values set. A Claude apps gateway uses `coworkSessionRetentionDays`, and the keys go in its catch-all policy plus every other policy that sets any of them.

**3. Update every computer.** Install Claude Desktop 4.16336.0 or later before the configuration change, because a user's work migrates on whichever version is installed when they first open Claude Enterprise afterward. If Anthropic has turned on the migration of memory for your organization, the minimum is 6.6395.0. Older releases can move a migrated project to the user's Claude account before its memory is copied, and that project's memory then isn't copied.

**4. Update in place on older Windows.** With the MSIX install on Windows versions before Windows 11 (build 22000), Windows 10 for example, don't uninstall or reset the app. Either action can delete the Claude (third-party) data.